A front-end developer at a language school is starting a new project for video conversation practice. She has to pick a version of her UI framework and wonders whether the newest is safe. For the Zoom Video SDK UI Toolkit, a pre-built video interface library, the must-remember rules in the Zoom plugin's ui-toolkit/web skill say to always use React 18, not 17 or 19. The skill's installation note adds that React support depends on the UI Toolkit version, and advises checking the peer dependencies of the installed package.

The same rules say to always import the toolkit's CSS file, which the skill's minimal example does with this line:

```javascript
import "@zoom/videosdk-ui-toolkit/dist/videosdk-zoom-ui-toolkit.css";
```

Both points match problems on the skill's list of common issues, which includes a React 18 peer dependency error and CSS not loading.